Whether you run an MCP client yourself decides which Claude Platform feature applies. To have Claude call tools on a remote MCP server with no client of your own, use the MCP connector. Local servers, prompts and resources are example cases for running your own client, and there the conversion between MCP types and Claude API types is handled by the SDKs' client-side MCP helpers.